The self-hosted worker in Claude Managed Agents (beta) comes prebuilt, and its job is to drive an environment whose type is `self_hosted`. Four kinds of detail are associated with these workers: the flags of the `ant beta:worker` CLI command, environment variables, filesystem paths and SDK helper options.